A youth soccer coach is equipping a weekend tournament for fourteen players. She needs water bottles, cones and a first-aid kit, and mentions that the club already owns a canopy.

Filling such a plan follows rules in the `planning-goals` skill of Anthropic's commerce-agents shopping agent. Every step gets its own search, and Claude sends all of those searches together in one round. Quantities come from the framing facts, meaning the goal, people, place, deadline and budget, and the number Claude sized for is written into the plan, so the coach can see that the bottles were counted for fourteen. The canopy step is marked as covered because she already has it handled. It receives no search and nothing to buy.